**The writer's system prompt in the Outcomes research-brief example**

The writer agent's system prompt in the Claude Cookbook Outcomes guide (May 3, 2026) limited the brief to no more than six sources and required a short verbatim quote for each. The purpose was to give the grader, the checking agent of Outcomes in the Claude Managed Agents beta, something concrete to test. With that format the grader can fetch every cited URL, search the page for the quoted string and check that the quote supports the claim. Each source entry followed this line:

```
[n] "verbatim quote from the page, 25 words or fewer" - Title - URL
```